`message_delta` is the Server-Sent Event in a Claude Messages API stream that reports the stop reason and the output token count. The stop reason is at `delta.stop_reason` and the count is at `usage.output_tokens`. After it comes `message_stop`, which ends the stream.

```
event: message_delta
data: {"type":"message_delta","delta":{"stop_reason":"end_turn"},"usage":{"output_tokens":12}}

event: message_stop
data: {"type":"message_stop"}
```

In this example the stop reason is `end_turn` and the output is 12 tokens.